**Q: On a `self_hosted` Managed Agents environment, do I just execute every `agent.tool_use` event as it arrives?**

No. Check permission first. On `self_hosted` environments in the beta Managed Agents API, sandbox-routed tools are executed by your client rather than the server, so your code has to respect the permission decision. Run a tool call only in one of two cases: its `evaluated_permission` is `allow`, or a `user.tool_confirmation` event has allowed it. If neither is true, don't execute the call. Seeing the `agent.tool_use` event is not enough on its own. Once a permitted call has run, report the result with a `user.tool_result` event whose `tool_use_id` is the id of that `agent.tool_use` event.